**Self-paced and no-prompt loops on Bedrock, Vertex and Foundry**

Claude Code users on Bedrock, Vertex or Foundry who wanted a loop that sets its own pace, or one that runs autonomously without a prompt, could count on both from version 2.1.248 (August 27, 2026). That release made the dynamic self-paced mode and the no-prompt autonomous default always available, on those providers and elsewhere, through the `/loop` command.